**Getting JSON from Claude 3-era models with a tool**

JSON output could be obtained from Claude 3-era models by way of tool use, given the right setup. Only one tool was supplied, and its name and description were phrased from the model's point of view. The request also had to tell the model explicitly to use that tool, which is the job of the `tool_choice` parameter. The July 2, 2024 Claude Cookbook guide "Retrieval augmented generation" records all three points in its evaluation answers.